A meetup organizer wants Anthropic's SEC filings agent demo running on his laptop before tonight's session and needs the exact steps. The Research Desk workshop app, in `research-desk/` of anthropics/cwc-workshops, requires Node.js 22+ and an Anthropic API key with Managed Agents access. It starts with three commands:

```bash
npm install
cp .env.example .env.local        # set ANTHROPIC_API_KEY and EDGAR_IDENTITY
npm run dev                       # http://localhost:3100
```

`EDGAR_IDENTITY` is the contact string the SEC requires on automated requests. In the app, he first runs **Setup → Provision the desk**, which is done one time. After that, **Scorecards → Analyze NVDA** shows a single analyst agent at work, and **Desk** opens the chat with the head of research agent. The `main` branch leaves parts such as the chat round-trip as stubs to fill in, with finished versions in `solutions/`.